**Anthropic-hosted Foundry and adaptive thinking**

The Anthropic-hosted option of Microsoft Foundry serves adaptive thinking, in which Claude determines per request whether to think and for how long, through the Messages API. Its supported models span five families. Fable is represented by Claude Fable 5.2, 5.1 and 5, and Mythos by Claude Mythos 5.2, 5.1 and 5. The Opus versions are Claude Opus 5.6, 5.5, 5, 4.8, 4.7 and 4.6. Claude Sonnet 5.6, 5.5, 5 and 4.6 and Claude Haiku 5.5 complete the set of 17.